With a festival approaching and seats unsold, a box office manager wants a final promotion with far more money behind it than the company allows for campaigns. The merchant agent in Anthropic's commerce-agents repository, which staff use to run the back office, has a marketing-campaigns skill that names the limit in play: its guardrail is the deployment's campaign budget cap. The cap belongs to the deployment, meaning the business's own setup of the agent, in line with the repository's note that business rules are the deployment's.

The skill also says what Claude should offer instead: the same send at the cap. The manager's last-call promotion can be proposed as she described it, with the budget brought down to the cap. Spending itself happens in the host's campaign system, the business's own campaign tool, after approval.